**Contradictions and cross-references when two prompts become one**

If two subagent prompts disagree, the owners should settle it, so the disagreement is written into `PLAN.md` instead of being resolved quietly. Lines that told one agent how to reach the other are removed, because a single agent now handles both jobs, while each prompt's procedure and domain knowledge carry over. The work begins by reading the two prompts and their tool lists next to each other. These are the prompt-writing instructions in `skill/steps/02-merge.md`, step 2 of Anthropic's single-agent-loop-kit.